**Q: I'm new to Claude Code and saw a line saying my account or API key may still be in the config file. Is this telling me my key is bad? What should I run?**

It's warning you about something else: that your account or API key may have been left behind in Claude Code's config file. Claude Code lists it among its authentication errors, and the full text is `Your account or API key may still be in the config file. Run claude auth logout.` The command to run is the one at the end of the message:

```
claude auth logout
```

A problem with the key itself has its own separate message, `Invalid API key`.